**I've got folders for several internal CAs, each with a `ca.crt`. Our Claude Enterprise MCP tunnel serves a certificate we issued. Which folder do I fingerprint?**

Choose the folder of the certificate authority (CA) that signed the `tls.crt` deployed on that install. Don't pick by date: the signer might not be your newest CA. Change into that directory and run:

```bash
openssl x509 -in ca.crt -noout -fingerprint -sha256 | cut -d= -f2 | tr -d : | tr A-F a-f
```

The command covers any deployment with your own server certificate, whether Helm or Docker Compose, on release 3.0.0 or later. Its output shows which CA under **Certificates** on the tunnel's page belongs to the install. Repeat it per install before asking an Owner to revoke a CA. On an earlier release, ask your Anthropic account team and revoke nothing until then.